# Advice column: "Do I have to write the orchestration code myself?"

**The question.** I have several hundred supplier documents to review with Claude Managed Agents. One conversation can't hold the job. Do I need my own code to split it among agents and merge the answers?

**The reply.** Not if you use dynamic workflows, a beta feature (header `managed-agents-2026-04-01`) meant for tasks that are too large for one conversation. You describe the work. The agent that the session runs, which is the agent on the primary thread, writes a workflow: a program that runs other agents and combines their results.

That program covers the pieces you were about to build:

- **Parallel work.** It can run many agents at the same time, which is called fanning out. Three agents might read documents side by side in one phase, a named stage of the run. Each works in a session thread that the server creates when the workflow needs it.
- **Routing.** Every agent returns its result to the program, and the session's agent is not the recipient. The program decides which agents come next and writes their prompts itself.
- **Handoffs.** The program can give one agent's result to another agent. The run's agents also share the same files in the session's sandbox, which is a second way to build on earlier work.
- **Iteration.** Within a phase, the program can repeat work and pick its next step from what an agent returned. Your final summary could be revised until a review passes or a set number of rounds is used up.